An organization owner in Claude for Government may open Config and find that a setting, such as the Claude Desktop banner under Appearance, is locked and will not accept changes. The lock comes from the tenant, the agency's deployment that holds all its organizations. A tenant administrator fixed the setting for everyone from the tenant view's Config page by saving it with Must use this value selected.